# Decision guide: which key meets which request in a 3P deployment

These choices reflect what Claude Desktop v19.28495.1 (2026-12-15) added or changed for third-party (3P) deployments.

**People want Design or Slides.** Both became generally available, yet neither switches on alone. Turn on `artifactsEnabled` along with `artifactsDesignEnabled`, `artifactsSlidesEnabled`, or the two together.

**Developers want Code sessions on remote machines.** SSH sessions in Code also graduated from beta, defaults unchanged. On managed installs, list the hosts in `sshHostAllowlist`. Time removals carefully, because dropping a host now stops the work running on it within minutes.

**Someone needs to save a script from an SSH host or WSL.** Set `remoteFileDownloads` to `all`, which began covering script files such as `.js`, `.ps1`, and `.bat`. It won't help with programs and installers such as `.exe`, which are still refused.

**Claude should exchange files with MCP servers.** Use `mcpFileUploadsEnabled` for sending a session's files to the `http` servers in `managedMcpServers`, and `mcpFileDownloadsEnabled` for saving what they return. Both are off by default and neither works in SSH or WSL sessions. Enable one only when you trust every server, since it covers them all.

**The operating system's account broker is missing or fails.** For the `broker` flow, set `browserFallback` to `true` in `inferenceIdpOidc` or `inferenceGatewayOidc` to continue sign-in in the browser. Register both flows' redirect URIs beforehand, and don't set `resource`.

**Claude should triage GitHub security alerts.** Include `all`, `code_security`, `dependabot`, or `secret_protection` in the built-in GitHub connector's `toolsets`. Claude can then dismiss, resolve, reopen, or assign alerts, asking first by default.